On a `session.status_idled` event, a Claude Managed Agents webhook handler has the session's ID in `data.session_id` but not the session's current state, because payloads are thin. It loads the session with the Python SDK's beta method `client.beta.sessions.retrieve()` and can then act on it, for example by notifying the user through its own `notify_user` function:

```python
data = event.data
match data.type:
    case "session.status_idled":
        session = client.beta.sessions.retrieve(data.session_id)
        notify_user(session)
```